**Q: Managed Agents in the Console: where?**

Look for its dedicated area, because Claude Managed Agents has its own section in the Claude Console. If the name is new to you, Claude Managed Agents is Anthropic's suite of APIs for building and deploying agents at scale. You define agents with specific tools, personas and capabilities, configure sandbox environments with the packages and network controls they need, and start sessions (individual agent runs) from your own application. Claude then does the work in an isolated container on Anthropic's infrastructure.